A 400 reading `Invalid claude_file_id format` can appear in the Claude Compliance API even when the ID was copied correctly from a chat message's `generated_files` array. The cause is a `claude_gen_file_...` ID sent to endpoints that take only the `claude_file_...` form from that array. The same endpoints also accept IDs from the message's `files` array and project file IDs such as `claude_proj_file_...`. They are the file endpoints at `/v1/compliance/apps/chats/files/*`.